**Q: Hi! Hobby project here. I've collected app store feedback and would love a positive/negative/neutral tag for each entry, and I'm in no hurry. What would the Claude request look like in Python?**

The Message Batches API fits, since it works asynchronously at half the standard price. Create one `Request` for every text, each holding a single user message:

```python
requests = [
    Request(
        custom_id=f"classify-{i}",
        params=MessageCreateParamsNonStreaming(
            model="claude-haiku-5-5",
            max_tokens=1024,
            output_config={"effort": "low"},
            messages=[{
                "role": "user",
                "content": f"Classify as positive/negative/neutral (one word): {text}",
            }],
        ),
    )
    for i, text in enumerate(items_to_classify)
]
```

The prompt names the three labels, asks for one word and appends the text. The model is Claude Haiku 5.5, with effort set to `"low"` through `output_config`. Keep `max_tokens` at 1024 rather than shrinking it: Claude Haiku 5.5 thinks by default, and that thinking counts toward the limit.